**Telling one failed Workspace update from another**

Many different failures of a Workspace update on the Claude API share HTTP status 400, so the status alone does not say what went wrong. A client of the beta Update Workspace endpoint should be ready for two kinds of failure: the general HTTP errors that any method can return, and codes specific to this endpoint, such as `invalid_storage_arn` or `user_profile_not_found`. The specific code is found in the response body at `error.details.error_code`.